# Troubleshooting: `/code-review --comment` and GitLab merge requests

In Claude Code, the `--comment` flag of `/code-review` posts a review's findings on a GitLab merge request as a single note. This requires Claude Code v2.1.257 or later, so check the version before anything else.

**Symptom: the findings appear in the terminal and nothing reaches GitLab.**
Claude Code posts through `glab`, GitLab's command-line tool. If `glab` isn't installed, Claude falls back to printing the findings in the terminal. Install `glab` and run the command again.

**Symptom: `/code-review --comment 123` doesn't treat 123 as a merge request.**
A bare number or a branch name counts as a merge request only when the checkout's origin is on `gitlab.com`. A self-managed GitLab instance needs one of the two explicit forms, which are the merge request's URL or a reference with an exclamation mark:

```text
/code-review --comment !123
```

Both explicit forms are also valid for a `gitlab.com` repository.

**Symptom: a second command typed on the same line never loads.**
Suppose you type this line, hoping to review and then run another skill:

```text
/code-review /fix-issue 123
```

When the `ultra` argument is absent, Claude Code takes everything after the effort level and flags as the review target, and a leading command name gets no special treatment. Here the target text is `/fix-issue 123`, and `/fix-issue` is not loaded as a second stacked skill. The same rule sets the order for a merge request review: type the effort level and flags first, then finish the line with the URL or `!123` reference.